**Q: Whenever I allow a new host for Claude Desktop, I tell everyone to quit and reopen the app. Is that still needed?**

Not for devices on Claude Desktop v20.3155.1 (2026-12-24) or later. In that release, a host added to the `allowedEgressHosts` managed configuration key began to work without an app restart. The key's older name is `coworkEgressAllowedHosts`, so you may know the setting under that name.

The change was about hosts that you add to the list. It shipped on 2026-12-24, the day both 20.3155.0 and v20.3155.1 were published, so confirm that your users have updated before you drop the restart reminder.